# Decision guide: progress updates or several short calls?

Your MCP tool takes a long time, and you have two techniques available. The choice follows from which product calls the tool, because Claude Code restricts how long a tool stays quiet and the Claude app restricts how long a call lasts overall.

**Will people call it from Claude Code?** Send progress updates, short messages that state how much work is done. Claude Code stops a call once the tool has sent no update and no result for the length of the idle timeout, which defaults to five minutes over HTTP and 30 minutes over stdio. Each update buys more time. In the MCP Python SDK, the method to call is `report_progress`, from an `async def` tool with a `ctx: Context` parameter:

```python
await ctx.report_progress(tablet)  # tablets finished so far
```

- If the work has short parts, report after each part.
- If one part lasts several minutes, report during the wait, and set a maximum waiting time.
- In either case, keep updates well under five minutes apart, so that the timer never approaches the timeout on either connection type.

**Will people call it from the Claude app on the web or desktop, through a remote server?** Split the work. A call there may last four minutes in total, and reporting progress isn't enough for anything longer. Design each call to end before that point, explain in its result what is still to do, and leave out completed work when Claude calls again.

**How do you recognize the Claude Code limit in an error?** Its message names the silence:

```plaintext
MCP server "rooms" tool "install_on_tablets" sent no response or progress for 300s; aborting.
```

Here `300s` is 300 seconds, the five-minute HTTP default.